**`anthropic_service_accounts` (data source)**

`anthropic_service_accounts` is a data source in the Anthropic Terraform provider, which is in public beta and is installed from the Terraform Registry under the source address `anthropics/anthropic`. A data source reads information into a Terraform configuration. This one returns service accounts, and it places them in a read-only list attribute called `items`, where each entry describes one service account.

```hcl
data "anthropic_service_accounts" "all" {}
```